**Q: Is qpdf's `--linearize` the flag for stripping out unused objects and compressing a PDF?**

That job is assigned to a different command in the pdf skill's REFERENCE.md in Anthropic's anthropics/skills repository. It lists `--linearize` for optimizing a PDF for the web, by linearizing the file for streaming. For removing unused objects and compressing, it lists `--optimize-level=all`. Both appear among its optimization and repair commands for qpdf, a command-line PDF tool, and each takes an input file followed by an output file:

```bash
# Optimize PDF for web (linearize for streaming)
qpdf --linearize input.pdf optimized.pdf

# Remove unused objects and compress
qpdf --optimize-level=all input.pdf compressed.pdf
```